Which kind of graph shows a year of tree-planting results best? Priya volunteers for a neighborhood greening group and has counts of saplings planted and saplings that survived. She is presenting them at the annual members' meeting, has no background in data visualization, and keeps switching between chart types without settling on one.

She can hand that decision to Claude for PowerPoint. Anthropic's changelog states that Claude "picks a chart that fits your data." The choice of chart is made by Claude, and it is based on the data that the user has.

In Priya's case, she would work on her meeting deck with Claude for PowerPoint, and Claude would select a chart suited to her planting and survival counts. She does not have to decide on the chart type herself.